**How Claude is organized inside Emergent's platform**

Emergent, a company that builds autonomous coding agents, uses Claude for five core functions: code generation, multi-agent orchestration, autonomous debugging, visual testing and architecture decisions. The description here follows Anthropic's customer case study, which refers to Claude without specifying a model version.

Code generation yields complete applications that average 5,000+ lines. That code spans Python backends, JavaScript frontends and database schemas.

Multi-agent orchestration means dividing work among separate Claude instances, each with a specialized task. In Emergent's arrangement, one instance manages frontend work and another handles backend logic. A third focuses on testing, and a fourth manages deployment.

In autonomous debugging, Claude analyzes stack traces, which are the records of function calls that led to an error. It identifies root causes and implements fixes without human intervention. Visual testing relies on Claude's vision capabilities to verify that the user interface (UI) functions. Architecture decisions include selecting appropriate tech stacks and implementing design patterns.

Emergent did not start out willing to give Claude broad freedom. CEO and co-founder Mukund Jha said that the bigger challenge, compared with integrating the API, was learning to trust the model. The team kept wanting to constrain Claude, add guardrails and limit its capabilities. In Jha's account, they then realized that "Claude performs better with more freedom, not less," and they gave it full access to virtual machines.